**Stopping a mistake from recurring in a Slack channel**

A correction given once becomes a standing rule when it is followed by "Update your memory for this channel so this doesn't happen again". To find out whether a bad entry is behind the mistake, send this in the channel:

```text
@Claude what do you remember about this channel?
```

Claude lists what it has saved, and any incorrect or outdated item can be changed or dropped by telling Claude to update or forget it. This is the way to check and correct Claude Tag memory.